A tech lead revising her team's porting guidelines after a pilot had to decide where to spend effort: correcting bad rules or adding missing ones. The run1-toml difference report in Anthropic's code-migration-kit-with-claude-code repository faced the same choice after comparing two TypeScript ports of toml 0.10.2's `encoder.py`.

Its conclusion was that the migration rulebook's weakness was silence, and that wrong rules were not the problem. Translation A, the rulebook-guided port, carried SILENCE markers at places where the rulebook or inventory gave no answer. They encoded 8 distinct unanswered questions. Two of them, float formatting and index semantics, let observable parity defects into A, meaning its output visibly differed from the Python original. The report closed with a queue of 10 proposed amendments to the rulebook and inventory, covering topics such as bug markers, exception mapping and dispatch tables.